Samir writes hooks, the handlers that run on events in an agent session, for an internal dashboard. He wants each logged event to show which model was in use and its context window, and he has been passing those values around in variables of his own.

Release 0.3.345 of the Claude Agent SDK for TypeScript added two fields to the `BaseHookInput` type: `model` and `context_window`. Samir can read them from the hook's input. Both are optional, so his logging code has to handle events where they are missing.

The same release extended the `Settings` type with `permissions.webFetchAllowRulesSkipAsk` and `sandbox.allowManagedExcludedCommandsOnly`. If Samir's typed settings object includes either key, he needs 0.3.345 or later for `Settings` to declare it.